# Questions and answers: checking on a spend limit increase request

*I have the ID of a spend limit increase request. Which Claude API call shows me that request?*
Use Get Spend Limit Increase Request, a beta organization endpoint. Send `GET /v1/organizations/spend_limit_increase_requests/{spend_limit_increase_request_id}` with your ID in place of the braces, and it returns that one request.

*Can I see the requester's spending while the request is still open?*
Yes. During the time that a request is `pending`, the response includes a `spend_summary` object that is live. The summary is for the requester, and it is given at the request's period.

*What does an approved request look like?*
Anthropic's example response shows one. It has `"status": "approved"` and `"period": "daily"`, and its `resolution` is the object `{"type": "decision"}`. Two timestamps accompany these, `created_at` and `resolved_at`, both in the form `"2019-12-27T18:11:19.117Z"`.

*That example is approved and still has a `spend_summary`. Is that summary live?*
The example does contain a `spend_summary` alongside the `"approved"` status. The stated behavior, a live summary, applies to requests in the `pending` state.

*Where do I find `auto_raise`, and what is in it?*
It is nested within `spend_summary`, not at the top of the response. In the example it holds `expires_at`, which is a timestamp, and `reverts_to`, which is an object such as `{"amount": "50000", "type": "amount"}`. The third member is `spend_limit_increase_request_id`, the same name that the endpoint uses for its path parameter.